A customer's example prompt-response pairs can serve as the basis for new high-quality responses, and similar prompts can be generated as well. Anthropic named these on December 3, 2024 as two ends of a range of data synthesis methods, meaning ways of producing synthetic training data for distilling Claude 3.5 Sonnet into Claude 3 Haiku. The methods are applied automatically by Amazon Bedrock Model Distillation.